**A $10 cap with $3 spent: what a replacement may be**

Consider a Claude Managed Agents (beta) session capped at $10 that has consumed $3 of list cost. A replacement cap of $5 is valid even though it is below the present cap, while exactly $3 is not, since the value has to strictly exceed what was consumed. The $5 cap is written "500" because the unit is cents. It goes in `max_list_cost`, which appears as `MaxListCost` in Go and C# and as `maxListCost` in PHP and Java.